**How to move open conversations from Claude Opus 5 to Claude Fable 5.1**

Suppose an application has long-running Claude API conversations that began on `claude-opus-5`, each holding `thinking` blocks that the client replays on every turn (preserved thinking). The team wants the next turns to run on `claude-fable-5-1`.

1. **Recognize the case.** Upgrading from the model a conversation started on is one of three common reasons to mix models. The other two are routing easy turns to a cheaper model and falling back when the primary is unavailable. All three engage the model check, which asks whether the current model reads blocks from the model that produced them.

2. **Change `model` and keep the history.** The prefix check tests whether the conversation before a replayed block is unchanged. Because `model` is not part of the conversation record, the new value is not an edit and cannot fail that check on its own.

3. **Expect success.** As of 2026-09-03, an upgrade returns HTTP 200 on the Claude API.

4. **Plan the rollback.** A downgrade also returns 200 as of that date, and so does a round trip back to the original model. Direction decides whether the earlier reasoning gets used. Claude Fable 5.1 reads thinking produced by Claude Opus 5, so the upgrade keeps it. Claude Opus 5 cannot read Claude Fable 5.1 blocks, so a rollback request runs without them while they stay in the client's `messages` array.

5. **Apply the same plan on other platforms.** When one model reads another's blocks, it reads them on every platform that offers both, Amazon Bedrock and Microsoft Foundry included. The account rules of preserved thinking still apply there.

6. **Confirm the current rule** on the Preserved thinking page before shipping, since the status codes above carry a date.